Set `mail.username` and `mail.password` together or not at all on a self-hosted Claude Managed Agents server. The first is the name that the server signs in to the SMTP server with, and the second is the password for that name, supplied as `CMA_MAIL__PASSWORD`. With just one of the two, the server can't send email, whichever one is missing. In some cases a lone username or password also keeps the server from starting.